**Q: I assumed the claude-quickstarts browser demo just switches on a ready-made browser tool whose interface I can't change. Is that how it's set up?**

No. The browser-use-demo in Anthropic's claude-quickstarts repository uses a custom tool definition with an explicit input schema, so the developer has full control over the tool interface. The setup looks like this:

```python
browser_tool = BrowserTool()

def to_params(self):
    return {
        "name": "browser",
        "description": BROWSER_TOOL_DESCRIPTION,
        "input_schema": BROWSER_TOOL_INPUT_SCHEMA,
    }
```

`BrowserTool()` creates the tool, and `to_params` returns its name, `"browser"`, along with its description and input schema. Both constants, `BROWSER_TOOL_DESCRIPTION` and `BROWSER_TOOL_INPUT_SCHEMA`, are in `browser_use_demo/tools/browser.py`. The README describes them as a complete example that you can use as a starting point for your own browser automation tools.